A bootcamp instructor is preparing a slide on how an AI-assisted code review can proceed from start to finish, and she wants a real example with a clear order.

The `review-pr` slash command in the anthropics/claude-cookbooks repository, stored at `.claude/commands/review-pr.md`, lays out six steps for Claude:

1. Check out the PR.
2. Gather PR context.
3. Review the code changes.
4. Present the review to the user.
5. Ask about posting the review.
6. Post the review, if the user approves.

The order puts the person in the loop before anything reaches GitHub. The user reads the review in step four, answers a question about posting in step five, and the post in step six happens only after confirmation. The first three steps fetch the pull request, collect its details and diff, and analyze the changes.